Reading through an example config, Samuel, a junior developer at a shipping broker, finds an agent nobody on his team created. He asks whether it is leftover filler he should delete.

It should stay, with one edit. The entry in the Claude Tag gateway sample (anthropics/claude-tag-wif-gateway-sample) is the **Control subject**, shown in the console's **Connect a gateway** dialog and used by the connection check. It is a reserved test agent, the same in every organization, and it sits under the organization's own prefix:

```
wimse://identity.anthropic.com/org/<YOUR_ORG_ID>/agent/cagt_01YcVfxkQb6JRzqk5kF2tNLh
```

The agent ID `cagt_01YcVfxkQb6JRzqk5kF2tNLh` stays the same everywhere, while the organization segment differs. The example config carries this subject with a placeholder organization ID, and Samuel must replace that ID with his organization's real one. If the subject has no matching entry, the control token gets 403.